**Q: I heard that computer use on the Claude Platform is now eligible for HIPAA-regulated work. True?**

Yes, with a condition attached. When computer use became generally available on the Claude Platform, Anthropic said it is now eligible for HIPAA-regulated workloads under Anthropic's BAA (business associate agreement). The eligibility is tied to that agreement.

Computer use is the capability for building agents that operate software they can see: given a screenshot, the agent clicks, types, and scrolls as a person at the keyboard would. The eligibility was announced together with an updated computer use tool that lets Claude take several actions per turn instead of one per model call.